**The Redis reference session store adapter**

The Redis adapter is the Claude Agent SDK's reference `SessionStore` for key-value stores, found at `examples/session-stores/redis` in the TypeScript SDK repository and `examples/session_stores/redis_session_store.py` in the Python one. It keeps one list per transcript. `append()` pushes transcript entries to that list, and `load()` reads the list in range. Alongside the lists it maintains a sorted index of sessions. No package is published for it, so copy it into your project and adapt it.